A photographer who thinks in finished compositions expects a brief for computer-made art to describe one picture: what sits on the left, what color fills the sky. The algorithmic-art skill in Anthropic's anthropics/skills GitHub repository asks Claude for something else. Its first step is to create an algorithmic philosophy, a computational aesthetic movement later expressed in p5.js code, and it specifies "not static images or templates".

The philosophy must guide the next version, the one that writes the code, to express ideas algorithmically rather than through static images. The skill states the principle in one sentence: "Beauty lives in the process, not the final frame." The brief is therefore interpreted through things like particles, flows, fields, forces, noise fields and seeded randomness, not through a fixed layout.